# Worked example: a slow video render called from Claude's code

A developer builds a Claude Messages API agent with a custom tool, `render_video`, and uses programmatic tool calling, in which code that Claude wrote calls the tool. A long render starts, and the application answers with a running result, a `tool_result` with `status: "running"`. The API returns a 400 error containing ``a `tool_result` for a call made by a program``.

**Why it failed.** A call that code makes can't be async, so it accepts no running result. A final result has to go in its place.

**Repairing this call.** The code waits about 4 minutes for the result, which gives two cases:

| Render time | What to send |
|---|---|
| Ends within about 4 minutes | One final result when the render is done |
| Takes longer | One final result within that time, saying that the render continues |

In the second case Claude can obtain the output from a later tool call. The developer adds a `get_render_status` tool that reports the state of the work.

**Preventing the error.** Renders are usually slow, so the developer sets this field on the `render_video` definition:

```json
{ "allowed_callers": ["direct"] }
```

Omitting `allowed_callers` also works. Claude then calls `render_video` directly, and a direct call can be async.

**An alternative that doesn't work.** A teammate proposes running the render through the bash tool and reporting it as running. The bash tool, like the wait tool, isn't a custom tool, and its calls can't be async either. That request would fail with `only when the call's tool is a custom tool that the request defines`. The repair would be to replace the call's results in `messages` with one final result, sent after the tool has finished.